shopify-discount-profit-calculator is a skill in the Shopify Sales & CRO Skills - Automations.app plugin from the Claude marketplace. It calculates break-even conversion and contribution profit for Shopify offers. The options it handles are percentage coupons, free shipping thresholds, bundles, or no offer at all. The skill also compares expected orders and checks discount stacking.